Sofia owns a quarterly report page, and her colleague Ben has editing rights on it. Ben mentioned `@claude` in a thread, and now he's asking why nothing came back from Sofia's session. The report is a Claude Code artifact, a live page published to claude.ai; on Team and Enterprise plans another person can be given the **Editor** role on it.

In Claude Code v2.1.228 or later, when another editor sends Claude a comment, the comment can also reach a session on Sofia's computer, and Claude can read the thread without her asking. Answering is a separate matter: Claude can answer in that thread once Sofia has sent her own comment to Claude there. She opens Ben's thread and posts a comment with **Send to Claude** selected, or mentions `@claude` herself.